**Q: The event name `cmek_preserve` makes me think Access Transparency is just a sub-feature of customer-managed keys. Is it?**

It isn't. Access Transparency, the record of human access to your covered Claude content by Anthropic personnel, does not require customer-managed encryption keys (CMEK). An organization without its own key can have it.

The two features do connect in two places. First, attaching a customer-managed key can turn Access Transparency on. Second, with CMEK, when Anthropic preserves content outside your key for safety reasons, a separate `cmek_preserve` event appears on the same Compliance API Activity Feed as your `anthropic_access` events. The preserved content is re-encrypted outside your key, and all other retained content remains under it.